Update Session, a beta operation of Managed Agents, changes a session's title on Google Cloud (Anthropic managed) through the curl call below. The project, the location `global` and the workspace ID sit in the URL path ahead of `/invoke`, and a `gcloud` access token from application default credentials authenticates the request.

```bash
curl https://claude.googleapis.com/v1/projects/$ANTHROPIC_GOOGLE_CLOUD_PROJECT/locations/global/workspaces/$ANTHROPIC_GOOGLE_CLOUD_WORKSPACE_ID/invoke/v1/sessions/$SESSION_ID \
    -H 'Content-Type: application/json' \
    -H 'anthropic-version: 2026-10-21' \
    -H 'anthropic-beta: managed-agents-2026-04-01' \
    -H "Authorization: Bearer $(gcloud auth application-default print-access-token)" \
    -d '{"title": "Order #1234 inquiry"}'
```